**The Claude Code install command on musl Linux**

On a Linux system whose C library is musl, Claude Code's install command installs the musl binary. That makes it the repair for a musl machine that received the glibc variant. The order matters: remove the existing installation, then run the install command. Alpine Linux adds a step between the two, which is installing the packages named in Claude Code's Alpine Linux setup instructions before the install command is run.